**`DocumentRetrieveResponse` in the Claude Compliance API**

`DocumentRetrieveResponse` is the Claude Compliance API object that holds project document information for compliance responses. It has five fields:

```
id: string
content: string
created_at: string
filename: string
user: object or null
```

The `id` is the project document identifier, a tagged ID. The `content` field carries the document text, `created_at` is the creation timestamp in date-time format, `filename` is the document's filename, and `user` describes the person who created the document.